Teams that want Claude to reach their Scribe guides, their mapped workflows and Scribe's work optimization insights can do so through a Claude marketplace entry. That entry lives at claude.com/marketplace/plugins/scribemcp and goes by the name Scribe MCP. It is the listing that connects those Scribe resources to Claude.